Some open employee leaves come with hard legal deadlines, including FMLA leave, state equivalents like California's CFRA and New York's PFL, USERRA leave, and ADA leave as accommodation. To watch these, the Employment Legal plugin in the Claude marketplace includes an agent that runs weekly, keeps track of the open leaves and sends alerts at decision points. The agent is called `leave-tracker`.